**Glossary for platforms running Enterprise Frontier Safeguards on Google Cloud**

Enterprise Frontier Safeguards (EFS) is in beta, which Google Cloud calls Preview. It keeps retained Claude prompts and responses in a Cloud Storage bucket that belongs to the platform, meaning the company that serves Claude to its own end customers.

**`active`.** The status that a saved bucket or key shows once Anthropic's check has passed. Checking usually takes about half an hour. In Python, `client.beta.organization.providers.google.projects.data_controls.retrieve(project_number)` reports progress. When a check fails, the platform corrects whatever the response names and saves its settings again.

**CMEK.** An optional customer-managed encryption key that the platform creates. It covers the records, which are encrypted copies of prompts and responses. Safety Cases and readable text copies fall under the bucket's own encryption instead. Disabling the key blocks access to the records and also stops end customers' requests.

**Data retention and data sharing.** Two Google settings that must both be off for Claude models in every linked project before enrollment. With either one on, Anthropic can retain that project's requests outside the platform's bucket.

**`efs-cases`.** The Pub/Sub topic that receives a message for each new or updated file under `review-cases/` or `review-notices/`. Every bucket has one `OBJECT_FINALIZE` notification per prefix, made with `gcloud storage buckets notifications create` after `pubsub.googleapis.com` is enabled in the bucket's project. A subscription delivers the messages to a ticketing or on-call tool.

**EFS key service.** The service that is given access to the platform's key. Its address for `us` is `cmek-service@pinnacle-antfort-ar-us.iam.gserviceaccount.com`, and the other regions use `ar-eu` or `ar-global` in place of `ar-us`. In each region that the key serves, the account needs `roles/cloudkms.cryptoKeyEncrypterDecrypter` and `roles/cloudkms.viewer`, granted with `gcloud kms keys add-iam-policy-binding`.